**Recording a calendar meeting as a HubSpot call activity**

To put a finished meeting on a deal in HubSpot, calendar details are written into call activity properties: the meeting title into `hs_call_title`, the meeting time into `hs_timestamp`, the length into `hs_call_duration`, and the text of the entry into `hs_call_body`. A single activity can carry several contacts, existing and newly created alike, along with the deal:

```
Associated contacts: Sarah Lin, Ben Rivera
Associated deal: Acme Q2 Expansion
```

Those names are invented sample data from the execute step of the log-call example for crm-autopilot, a skill in Anthropic's small-business plugin.